A hobbyist game developer on the Max plan types `/model` in Claude Code just before the holidays, intending to pick Claude Sonnet 4.6 for a refactor. The menu doesn't show it, though he remembers choosing it earlier that month.

His memory fits the timeline. Sonnet 4.6 was removed from the Claude Code model list on the Pro, Max, and Ultra plans, and as of December 17, 2026, it could no longer be selected there. Since Max is one of the three affected plans, the entry is gone for him. Anthropic recommends Claude Sonnet 5.5 as the replacement, so he can select that from the same `/model` menu, and the switch takes effect immediately.